**Splitting a Claude Code bill across developers**

An engineering manager who wants Claude Code cost per developer needs two things from a query: only Claude Code spend, and one grouping per identity. The beta Usage and Cost Analytics API supplies both on its cost endpoint, where the product filter value is `claude_code` and the grouping is `actor`, written together as `products[]=claude_code&group_by[]=actor`. If the organization is a Claude Console organization and activity data matters too, per-user activity with estimated cost is available from the Claude Code Analytics API.